A manufacturer's developer builds an adoption chart that splits cloud conversations with Claude by the app that created them. She has been guessing from who owns each conversation, and the counts look wrong.

The Compliance API for Claude Enterprise states the origin directly. Each record from `GET /v1/compliance/apps/sessions/remote` has `product_surface`, which identifies the product that created the remote session:

* `claude_projects` is for sessions in the new projects experience.
* `cowork_remote` is for Cowork sessions in the cloud, including those started on claude.ai web or mobile and cloud runs of Cowork scheduled tasks.
* `claude_tag` is for Claude Tag sessions started in Slack.

She groups the chart on this field. The value is a string or `null`, so the chart also needs a bucket for sessions with no surface given.